The protected-resource metadata for Zoom Whiteboard MCP (Model Context Protocol) advertised three supported OAuth scopes, as recorded in the Whiteboard MCP reference of the partner-built Zoom plugin for Claude. A scope is a named permission on an access token. One of the three is a write scope and the other two are read scopes:

- `whiteboard:write:whiteboard`
- `whiteboard:read:list_whiteboards`
- `whiteboard:read:whiteboard`